**Re-pairing a Slack workspace without cancelling its data deletion**

Pairing a Slack workspace back to the same Claude organization right after a Claude Tag disconnect can cancel a deletion that is still starting. An admin who wants the data gone should let a few minutes pass; a pairing made after the deletion has run begins without that data. Disconnecting leaves the Claude app installed in Slack, so a workspace admin starts the new pairing, with either the former organization or another, by sending `@Claude connect` in the workspace.